**Q: Concentration number with no limit on file. What does the rebalance review write?**

It writes "no stated reference on file". The portfolio-rebalance-review skill in Anthropic's Claude for Financial Advisors plugin requires every drift, risk and concentration figure to carry its governing reference, the standard the figure is measured against. Claude is told to name that reference once, in the form used by the review's Data Note, and to reuse it everywhere the figure appears. Each figure is then framed as within or outside the reference and never as good or bad. Where no reference exists, the skill calls for the phrase above, and its Executive Summary rules forbid substituting words like "typical" or "high".